**Q: A colleague told me Cursor went from roughly 15 people to several hundred in about two years. That sounds exaggerated. Is it right?**

A: Your colleague is right, going by Anthropic's Problem Solvers page, which features founders building on Claude. It says that Cursor, the AI-native coding platform, was "just 15 people in a room" two years before the page was written and had since reached 700, serving over 60% of Fortune 500 companies. Anthropic adds that Cursor worked with it for most of those two years, and that the two companies grew alongside each other, "each pushing the other forward."